# Practice problems: what a failed strict call does to the rest of a request

Background: on the Claude API, `strict: true` makes a tool's inputs follow its JSON Schema. A strict call fails to match when its input breaks the schema or when it names a client tool absent from the request. All problems assume `claude-opus-5-6`, a model later than Claude 5.5.

**Problem 1.** A server tool is marked strict, and Claude's call to it doesn't match. Does the tool run?

*Answer:* No, because a strict server tool executes only on a matching call. The exception is code execution.

**Problem 2.** Inference hooks govern a request that includes server tools and MCP tools. A strict call fails to match. What outcome must the client be ready for?

*Answer:* The response can end with the stop reason `schema_enforcement_failed` in place of running those server or MCP tools. The client discards it and executes none of its calls.

**Problem 3.** After a failed call, the thinking visible in the response seems too short to explain how much of the output token limit was consumed. Why might that be?

*Answer:* Thinking that the response doesn't return can still count toward the output token limit. The response might also contain no more thinking blocks from that point on.

**Problem 4.** The request relies on two context management features, compaction at a token threshold and tool result clearing. Can the client count on them after the failed call?

*Answer:* Not within that request. Either one might not run again until the client sends its next request.